# Timeline: From Practice Setting to Company Profile

This sequence follows the opening stages of a full `/cold-start-interview` run in the corporate-legal plugin from Anthropic's `anthropics/claude-for-legal` repository. The skill directs Claude through each step and saves the results in the plugin's config file.

**Part 0, practice setting.** Claude asks once, early, what setting the user practices in, so that the company profile questions and each module's escalation question take the right branch. The reply is recorded on a `**Practice setting:**` line under `## Company profile`.

**End of Part 0, config write.** Claude writes three sections directly after the config's first section, following the template: `## Who's using this`, `## Available integrations` and `## Outputs`. Every skill in the plugin relies on them to choose a work-product header and to decide how a feature falls back.

**Part 0.5, module selection (1–2 minutes).** The user says which practice areas are part of regular work: M&A, Board & Secretary, Public Company or Entity Management.

**Part 1, company profile (2 minutes).** This part runs whichever modules are active. Claude opens by asking for a delegation-of-authority policy, a board-approved authority matrix or a prior corporate-governance memo.

- With a document in hand, Claude extracts the company's identity, the legal team's size and the escalation and authority structure, confirms its findings with the user, and drops the detailed questions that the document answered.
- Without one, Claude asks for the company name to use in outputs, the industry, whether the company is private, public or a subsidiary of a public company, the primary jurisdiction of incorporation, the size of the legal team and the escalation contact.

**End of Part 1.** The answers go into `## Company profile` in the config.